Deciding who can work on a Zoom Whiteboard project maps to one scope per action. Sharing the project to new users needs `whiteboard:write:project_collaborator`; viewing its collaborators needs `whiteboard:read:project_collaborator`; changing them needs `whiteboard:update:project_collaborator`; taking one off needs `whiteboard:delete:project_collaborator`. All four are also available with `:admin` appended. That is how the Zoom plugin, a partner-built Claude plugin in Anthropic's knowledge-work-plugins repository, lists them in its granular OAuth scopes reference, granular-scopes.md.